**Precision and recall as inputs to moderation refinements**

Precision and recall are example metrics that Anthropic suggests tracking for a deployed content moderation system built on the Claude API. Precision is the share of flagged content that truly violates policy, and recall is the share of violating content that gets flagged. The assessment should happen regularly rather than once. The resulting data then guides iterative refinement of three things: the moderation prompts, the keywords and the assessment criteria. This belongs to the production practice of continuously evaluating and improving.